**Most of my eval cases are done and the new prompt is clearly ahead of baseline. Can I call the round now?**

Wait for the rest. When you hill-climb a Claude app with `/claude-api hillclimb`, repeating change-and-rerun rounds against a fixed eval, a round's score should not be reported until every case has landed. A partial read can show a sign that flips when the batch finishes, so an apparent gain can end as a loss, or the reverse.

If someone really needs a figure mid-run, flag it as `N/total`, where `N` is the number of cases finished and `total` is the full count. That label marks the figure as incomplete, and the round's actual score follows once the last case is in.